Priya reviews pull requests for a team that builds a Claude Code plugin. A teammate says the hook configuration "passed validation," and she wants to know what that covers before she approves it.

The teammate ran `validate-hook-schema.sh` from the hook-development skill of the plugin-dev toolkit (anthropics/claude-plugins-official on GitHub) against the plugin's `hooks.json` file. That script makes seven checks. It confirms the file is valid JSON and that required fields are present. It verifies that hook event names are valid and that each hook has a proper type, meaning `command` or `prompt`. It checks that timeout values fall in valid ranges, detects hardcoded paths, and looks at prompt hook event compatibility.

Priya can repeat the check herself:

```bash
./validate-hook-schema.sh hooks/hooks.json
```

Those checks concern the configuration file. The hook scripts themselves are handled by the toolkit's `hook-linter.sh` and `test-hook.sh`.